**Skipping a version: Claude Opus 5 to Claude Opus 5.6**

*We never adopted Claude Opus 5.5. Going straight from Claude Opus 5 to Claude Opus 5.6, which prompting topics changed along the way?*

Two guides describe that path, because each compares its model with the previous one. "Prompting Claude Opus 5.5" lists differences from Claude Opus 5: effort calibration, prompts written for thinking disabled, user-facing progress updates, safeguard refusals, and tools for complex visual inputs. "Prompting Claude Opus 5.6" lists differences from Claude Opus 5.5: effort, research and long agent tasks, progress updates, the detail and length of written work, and safeguard refusals. A technique measured on Claude Opus 5.5 needs testing against your own evaluations before you apply it to Claude Opus 5.6.